**TypeScript service on SPIRE, and we'd rather not deploy spiffe-helper. Can it still authenticate to the Claude API?**

Yes. For languages other than Python and Go, which have mature SPIFFE Workload API clients, hand the token over through a file that you write yourself. Fetch the JWT-SVID (the workload's signed SPIFFE token) with your runtime's Workload API client, or run `spire-agent api fetch jwt`. Write the token to a file and set `ANTHROPIC_IDENTITY_TOKEN_FILE` to its path.

From there it behaves like the spiffe-helper method. The Anthropic SDK reads the file on every token exchange, so keep a fresh token in it. Also set `ANTHROPIC_FEDERATION_RULE_ID`, `ANTHROPIC_ORGANIZATION_ID`, `ANTHROPIC_SERVICE_ACCOUNT_ID` and `ANTHROPIC_WORKSPACE_ID`.